**Q: What is Rowan, the thing from Rocket Money? Is it a separate app?**

Rowan is a financial assistant built on Claude models, and it sits on top of the existing Rocket Money app. Rocket Money is a personal finance app that tracks spending, cancels subscriptions, negotiates bills, and automates savings, and Anthropic's Q&A with the company calls Rowan its newest product. Users reach Rowan by text message. In that Q&A, Aaron Dignan, Rocket Money's VP of Product & AI, said an in-app version was coming soon, so texting was the way to use it at the time of the interview.